# Design note: tools for a coding assistant on the Claude API

**Context.** The assistant must run shell commands, edit files, keep notes and start our slow build job. Under the Claude API's tool-use contract, we declare the available operations and the shape of their inputs and outputs. Claude determines when and how to call them as the conversation develops. This note records which schemas we will offer.

**Decision 1: use Anthropic-schema tools where they exist.** Anthropic publishes schemas for `memory`, `bash`, `text_editor`, `computer` and `browser`, which cover scratchpad memory, shell commands, file editing, desktop control and browser control. We will use `bash`, `text_editor` and `memory`.

*Alternative rejected:* writing our own shell and edit tools. The published schemas are trained-in, meaning that Claude has been optimized on thousands of successful trajectories with those exact tool signatures. It calls them more reliably than a custom equivalent and recovers from errors more gracefully.

*Consequence:* execution stays with us. These tools are client-executed in the same way as a tool that we define. A `tool_use` block arrives in the response, our code performs the operation, and we send back a `tool_result` block.

**Decision 2: make the build job a user-defined tool.** Its logic is specific to our system, so we write the schema as well as the code.

**Open question: async handling.** Builds are slow, which makes the tool a candidate for async tools, an optional mechanism for slow user-defined tools. The application replies to the call with a `tool_result` block while the tool is still running and delivers the output afterward. Our current loop runs each tool to completion while `stop_reason` is `"tool_use"`, and adopting async tools requires modifying it. We will start with the standard loop.